Every Monday, a seed catalog company's developer asks the admins what tool sets they've made for Claude in Slack, then types the answers into a text file. A few lines of Python replace that routine.

The tool sets are Claude Tag Bundles, named sets of access that can be attached to Slack channels or workspaces. The Claude Tag API, in beta for Claude Enterprise organizations only, lists them for an Enterprise Admin API key with `read:claude_tag`:

```python
client = anthropic.Anthropic()

bundles = client.beta.organization.claude_tag.bundles.list()

for bundle in bundles:
    print(f"{bundle.id}: {bundle.display_name}")
```

Each line shows a Bundle's ID, which starts with `capp_`, followed by its name. The response is paginated, but the `for` loop fetches more pages as needed, so the output covers every Bundle in the organization. The order is newest first, which puts last week's additions at the top.